`data` and `next_page` are the two top-level fields of a successful (200) JSON response from List Connectors, `GET /v1/organizations/connectors` in the Claude API. `data` is an array of connector objects, each describing a remote MCP server the organization added for its members. `next_page` is a string or null, and holds the token to pass as the `page` query parameter to retrieve the next page. The Connectors API is in beta for Claude Enterprise organizations only, and is unavailable to Claude Platform (Claude Console) organizations or those with HIPAA readiness enabled.